**How many ways are there to show someone else's shared screen in the Zoom Video SDK for Web?**

Two, according to the screen share guide in the Zoom plugin of the anthropics/knowledge-work-plugins repository. The canvas-based method passes your own canvas to `startShareView`, and the guide labels it legacy. The VideoPlayer-based method calls `attachShareView`, which returns a VideoPlayer element that you append to the page; the guide recommends it for SDK 2.2.10 and later. Both run on the media stream, typically inside an `active-share-change` handler that supplies the sharer's `userId`:

```javascript
const stream = client.getMediaStream();

// Canvas-based
const receiveCanvas = document.getElementById('share-view-canvas');
await stream.startShareView(receiveCanvas, userId);

// VideoPlayer-based
const element = await stream.attachShareView(userId);
document.getElementById('share-container').appendChild(element);
```

The canvas view ends with `stopShareView()`, and the VideoPlayer view ends with `detachShareView(userId)`.